When a product's code changes, a ticket, pull request, thread, pasted context or existing docs draft can serve as the starting point for documenting that change automatically. The skill that accepts any of these and does the documenting is document-code-change, which ships in the GitBook plugin available in the Claude Marketplace.